**Q: I'm auditing older Claude Managed Agents sessions. If an `agent.mcp_tool_use` event lacks `evaluation`, I figure it simply predates the field. Correct?**

That inference is wrong for MCP tool events. In the beta Managed Agents API, `evaluation` names the resolved `permission_policy` (`always_allow`, `always_ask` or `auto`) behind `evaluated_permission`. An `agent.mcp_tool_use` event recorded before the field existed still reads with a value, namely the arm that its `evaluated_permission` implies: `always_allow` for `allow` and `always_ask` for `ask`.

The field is absent only when the server refused the call before any policy applied, for example because the named tool is not enabled in the session. Such a refusal has `evaluated_permission` set to `deny`. In your audit, record a missing `evaluation` on this event type as a pre-policy refusal.